**Q: We haven't hooked up our ERP or maintenance system to anything. I figured that rules out the morning plant pulse in Claude for Manufacturing until we do?**

It doesn't. The morning-plant-pulse skill requires no connectors and runs on the export folder alone. It reads the planning, production and maintenance exports, as CSV or XLSX files, from the M365 export folder. Where an ERP is connected (NetSuite or Infor M3), it also reads standard cost and open work orders from it. Maintenance work orders in progress come from a CMMS connector, the link to the plant's maintenance system, if there is one, and otherwise from the maintenance export.